"We ran at `high` before, so we'll run at `high` again," says the developer of a music-theory tutoring app that is leaving Claude Opus 5 for Claude Opus 5.6. The reasoning sounds safe, but it assumes that the label means one fixed amount of work.

Effort, set on the Messages API through `output_config.effort`, does not behave that way: a given level produces different amounts of thinking on different models. For Claude Opus 5.6, the recommended approach is to begin at `medium`, try several levels, and compare quality, cost, and latency on the application's own tasks.

For the tutor, those tasks might be a fixed set of real harmony exercises run at each level. Coming from Claude Opus 5, the default also drops from `high` to `medium`, so a request that omits effort lands on that starting level.